The idle-return prompt is a feature added in Claude Code 2.1.84. It nudges users who come back after 75 or more minutes to run `/clear`, which reduces unnecessary token re-caching on stale sessions. The same release made background bash tasks surface a notification after about 45 seconds when they appear to be stuck on an interactive prompt.